**Scope of a hand-entered Claude Desktop on 3P configuration**

Third-party inference settings typed into Claude Desktop on one computer affect just that device and that user account, so other machines and other accounts don't receive them. The user can reopen **Developer → Configure Third-Party Inference…** whenever a value needs changing, and can get standard Claude Desktop back by picking the Anthropic sign-in option at the sign-in screen. In this single-machine setup of Claude Desktop on third-party (3P), the settings are written to the application's local config file.